# Choosing a way to add an MCP server in Claude Code 0.2.32 to 0.2.36

Claude Code, Anthropic's coding tool started with the `claude` command, can work with MCP servers, which are programs that implement the open MCP standard. Releases dated April 2, 2025 introduced three ways to add such a server, each suited to a different starting point.

| Starting point | Command | Added in |
|---|---|---|
| The servers already existed in Claude Desktop | `claude mcp add-from-claude-desktop` | 0.2.36 |
| The server definition was available as JSON | `claude mcp add-json <n> <json>` | 0.2.36 |
| The user wanted guided steps | `claude mcp add` | 0.2.32 |

**Servers already in Claude Desktop.** Version 0.2.36 added an import command that brought MCP servers over from Claude Desktop:

```
claude mcp add-from-claude-desktop
```

**A definition in JSON.** The same version let a user supply the server as a JSON string on the command line:

```
claude mcp add-json <n> <json>
```

**Guided setup.** Version 0.2.32 introduced an interactive MCP setup wizard. Running `claude mcp add` led the user through a step-by-step interface. This option carries a warning: version 0.2.108 (May 13, 2025) deprecated the wizard interface in favor of other MCP commands, so instructions that describe the wizard reflect the releases before that date.

**When the added server reported errors.** Whichever route was chosen, a diagnostic aid had been in place since version 0.2.31, also dated April 2, 2025. That release added an MCP debug mode, turned on by running Claude Code with the `--mcp-debug` flag, which gave more information about MCP server errors.